**Why does Anthropic's Python async-tools loop call `messages.pop()`? Deleting history seems wrong.**

It rebuilds the message it removes. With async tools on the Claude Messages API, a slow call gets a first `running` result and a final one later. If Claude's response in between was left out of `messages`, for example because it was empty, the last `user` message has no response after it. New results go into that same message, merged by `tool_use_id`:

```python
def add_results(results):
    if last_results:
        messages.pop()
    for result in results:
        last_results[result["tool_use_id"]] = result
    messages.append({"role": "user", "content": list(last_results.values())})
```

`last_results` is a dict that is cleared whenever a response is stored. A call's newer result replaces its older one, which is correct when a final result follows a first `running` result. A loop that sends progress updates needs different rules.